A delete request for a formerly attached user profile has to travel through a Claude Platform workspace that isn't archived. The reason is that archiving, which you must do to every workspace that has the end customer's profile attached, stops all requests through those workspaces. Use a different, unarchived workspace for `DELETE /v1/user_profiles/{id}`. Should the Claude API return a `400`, follow its message, which can give a time to wait before retrying.